Dmitri tests network isolation on his Kubernetes cluster every few weeks. To save time he reuses last month's settings, including the address of the machine that hosted the test pod back then, though a new pod may land elsewhere.

His pods are Claude Code self-hosted runners behind the self-hosted Agent Proxy (public beta), and his test is the egress check script, `egress-check.sh`. Its `NODE` value lists the addresses that the script tries in order to confirm that the pod can't connect to its own node.

For a pod or container, Dmitri sets `NODE` before each run, once that pod or container is running. He lists the addresses of its node or host, including each IPv6 address there other than `::1`, without prefix lengths, followed by an open port. Each `fe80::` address ends with `%` and the pod's interface name:

```bash
NODE='10.0.0.5 fd00::5 fe80::1%eth0 10250'
```